For the fifth time this month, a frontend developer types "we use pnpm, not npm" into Claude Code. She has started keeping a note of project basics to paste at the top of each session. Claude Code's `/init` command is the one-time fix. She opens her main repository, runs `claude`, and types:

```
/init
```

Claude reads the project structure and writes a `CLAUDE.md` file holding the build commands, architecture, and conventions. Every future session in that repository starts from `CLAUDE.md` automatically, so the pasted note can go. The command takes about thirty seconds and is run once per repo, so her other repositories each need their own `/init`. The file works best as a cheat sheet kept under two screens long.